**Q: We're about to ship a feature where Claude clicks and types on a desktop for our customers. Can we just turn it on by default?**

Don't enable it silently. Before you turn on computer use in your own product, tell your end users about the relevant risks and get their consent. The computer use tool on Claude Platform gives Claude screenshot, mouse and keyboard control, and it carries risks that standard API features don't, especially when it interacts with the internet. One risk to explain is prompt injection, where instructions on a webpage or in an image might override yours or cause mistakes. The order matters: disclosure and consent come first, and enabling the feature comes after.